Before starting deep debugging on a Zoom Meeting SDK integration for Linux, a developer can run a short set of preflight checks. The Zoom plugin, found under `partner-built/zoom-plugin` in Anthropic's knowledge-work-plugins repository on GitHub, collects those checks in `skills/meeting-sdk/linux/RUNBOOK.md`. A skill does not require this file: `SKILL.md` is the skill's entrypoint, while the checklist is only a recommended operational convention. Its title is "Meeting SDK Linux 5-Minute Preflight Runbook".